**Q: Refusal came back, no credit token in it. A teammate says fallback credit tokens are issued automatically for all refusals. True?**

Your teammate is mistaken. Fallback credit, the Claude Platform feature that spares you a second caching charge when a refused request is retried on another model, is in beta and has to be requested. A refusal includes a credit token only when the request that was refused had the beta enabled. The beta header value is:

```
fallback-credit-2026-07-01
```

Check whether the refused call carried it. If it didn't, that explains the missing token. Send the beta on every request that might be refused, so that a token is there to redeem whenever a refusal happens.